An agent successfully ran a command on your restored self-hosted Claude Managed Agents deployment, but loose ends remain. Scheduled deployments that you paused are unpaused by their creators, so ask those people to resume the ones still wanted. Idle cleanup goes back on only after you check that the timing is safe. A deployment using the Files API also needs a list of files that no longer have contents, which `cma-server files audit` produces when run according to the new archive's documentation.